Suppose a message is valid only in certain protocol states, yet its handler can be dispatched in other states too and no code checks which state the program is in. The handler then runs earlier than the required ordering permits. The Claude Security plugin's attack-surface-analysis skill, in its early reachability audit, labels this shape of ordering gap a "missing state guard". It differs from "parse before state check", where a guard is present but runs too late.